Kenji maintains a nightly job that copies his organization's Workspaces into a reporting database. A colleague points out that one is always absent, although it was never archived. Kenji had been planning to insert the row by hand.

The absent entry is the organization's default Workspace, and the Claude API's List Workspaces endpoint (`GET /v1/organizations/workspaces`) leaves it out unless told otherwise. The boolean query parameter `include_default` decides whether it appears. It defaults to `false`, so a plain request never contains it. Setting `include_default` to `true` brings it into the response.

```bash
curl "https://api.anthropic.com/v1/organizations/workspaces?include_default=true" \
    -H 'anthropic-version: 2026-10-21' \
    -H "Authorization: Bearer $ANTHROPIC_API_KEY"
```

This switch is separate from `include_archived`, which governs archived Workspaces and also defaults to `false`. A job that wants both kinds sets both parameters to `true`.